**Finding out which sites the sandbox blocked in a `claude -p` run**

During a `claude -p` run, Claude Code's sandbox may block a site while there is no one to ask whether it should be allowed. To learn afterwards which sites those were, read the run's JSON output. The January 5, 2027 release, Claude Code 2.1.359, started reporting every such site there, and the place to look is the field called `permission_denials`.